**Telling the Claude API which file to delete**

To pick out the file that a deletion applies to, a caller of the Claude API writes that File's ID directly into the URL path, after `/v1/files/`. The path needs nothing else, because the Delete File endpoint (beta API reference) defines exactly one path parameter. That parameter is a string named `file_id`, and it gives the route its form `DELETE /v1/files/{file_id}`.